# Planning Q&A: can customer-billed work move to Message Batches?

A team runs nightly report summaries on `claude-haiku-5-5` through the Claude API, with each customer paying through linked billing. Linked billing is in beta under Claude Platform OAuth, and its behavior can change. The team wants to move the job to Message Batches.

**Will each request in the batch still bill its customer?**
No. A batched request that bills a customer comes back as an `errored` batch result with `invalid_request_error`. The failure shows up in the individual result, so read the results. The fix is to send that request billed to your own organization.

**Could we call Message Batches with the customer's access token instead?**
That fails too. Message Batches is an endpoint that doesn't take a customer's access token, and the call returns a `403 permission_error` that carries no error code. Use your operator service account, the service account that operates your OAuth app.

**What if Anthropic has limited our organization to billing customers?**
Such an organization can't pay for requests itself, and it can't use Message Batches at all. Creating a batch returns a `403 permission_error`, again with no error code.

**Some summaries use billable code execution features. Does staying out of batches solve that?**
It doesn't. A request that bills a customer and uses billable code execution features is rejected with a `400 invalid_request_error` that has no error code. Send it as your operator service account, billed to you. That remedy isn't available to an organization limited to billing customers.

**So what does the move cost us?**
Batched summaries become your organization's expense. Summaries that customers should keep paying for stay outside Message Batches and can't use billable code execution features.